Asking for shorter answers and raising `max_tokens` are the two output-length levers on the Claude API, and their jobs differ. The first saved about 13% in Anthropic's tests, from 39% fewer output tokens, with faster responses and no quality cost. The second, a higher output cap, saves nothing. With `max_tokens` at 64,000, cost per solved task did not rise and latency was neutral, while one coding benchmark gained up to 57 points in tasks solved and another gained none.